An aliased `provider "anthropic"` block supplies organization-level access in a Claude API Terraform configuration that also manages Managed Agents resources. Its `profile` argument names the profile created by `ant auth login --profile admin --scope org:admin`. This block can't set `workspace_id`. Each organization resource or data source selects it in a `provider` line:

```hcl
provider "anthropic" {
  alias           = "admin"
  organization_id = var.organization_id
  profile         = "admin"
}

resource "anthropic_workspace" "research" {
  provider = anthropic.admin
  name     = "research"
}
```